One host is enough for a customer support agent on Claude Managed Agents (beta) that checks an order and consults a help center before drafting a reply. An order lookup executed by your own application requires no host at all. Only the help center, read through `web_fetch`, has to be listed. In Python, that one-host allowlist goes into `allowed_hosts` under `limited` networking when you call `client.beta.environments.create`:

```python
environment = client.beta.environments.create(
    name="support-agent",
    config={
        "type": "cloud",
        "networking": {"type": "limited", "allowed_hosts": ["help.example.com"]},
    },
)
```